`/infringement-triage`, a skill in the ip-legal plugin of Anthropic's claude-for-legal repository, tells Claude to offer a cease-and-desist draft only when the triage points toward an assertion and the practice profile's posture supports it. The practice profile is the plugin's record of a team's enforcement posture, portfolio and approval matrix. The offer reads:

> Want me to draft a cease-and-desist on this? Run `/ip-legal:cease-desist`. I'll use the flag list from this triage as the factual basis and apply the approval chain from your practice profile — the letter won't go anywhere without the approver signing off.